**Q: Our desktop client is C++ on Windows with Zoom meetings embedded. How do we read AI Companion status and loop through whatever features the meeting has?**

Start with `#include "zoom_sdk.h"` and get an `IMeetingService*` from `SDKInterfaceWrap::GetInst().GetMeetingService()`. Calling `GetMeetingAICompanionController()` on it yields an `IMeetingAICompanionController*`. The AI Companion reference in the partner-built Zoom plugin for Claude, in Anthropic's knowledge-work-plugins repository, then uses `IsAICompanionEnabled()` for status and `GetAvailableFeatures()`, which in the Zoom Meeting SDK for Windows returns an `IList<AICompanionFeature>*` that you iterate with `GetCount()` and `GetItem(i)`.

```cpp
#include "zoom_sdk.h"

IMeetingService* meetingService = SDKInterfaceWrap::GetInst().GetMeetingService();
IMeetingAICompanionController* aiController = meetingService->GetMeetingAICompanionController();

bool isEnabled = aiController->IsAICompanionEnabled();

IList<AICompanionFeature>* features = aiController->GetAvailableFeatures();
for (int i = 0; i < features->GetCount(); i++) {
    AICompanionFeature feature = features->GetItem(i);
}
```